An alert channel for a brewery's recipe-scaling tool fills up with this 400 error minutes after a deploy to Claude Sonnet 5.6:

```text
"thinking.type.enabled" is not supported for this model. Use "thinking.type.adaptive" and "output_config.effort" to control thinking behavior.
```

The developer had always allotted a fixed number of tokens for reasoning. That allotment is a thinking budget, sent as `thinking: {"type": "enabled", "budget_tokens": N}`, and Claude Sonnet 5.6 rejects it.

The replacement has two parts. Adaptive thinking, `thinking: {"type": "adaptive"}`, lets the model determine when and how much to think. An effort level in `output_config.effort` is the only request parameter that controls how much Claude Sonnet 5.6 thinks. No fixed mapping links a budget to a level, so the developer tests two or three levels, beginning with `medium`.